A general counsel at a mid-sized manufacturer has just read through an analysis of a document demand served on her company, and she wants it to finish with clear choices rather than trail off. The subpoena-triage skill, part of the litigation-legal plugin in Anthropic's claude-for-legal GitHub repository, is written to end that way. It tells Claude to close its output with a next-steps decision tree, a set of branching options for what to do now, as defined under `## Outputs` in the plugin's CLAUDE.md file. Claude is told to customize the options to what the triage just produced, rather than repeat a generic list. The skill divides the work in one line: "The tree is the output; the lawyer picks." Claude lays out the branches, and the general counsel decides which one to take.